Two size limits decide whether a file mentioned in a Claude Code prompt gets its content pulled in right away. The file has to fit within the Read tool's token limit, which defaults to 25,000 tokens, and any text file above 256KB is left out. Within those bounds, prefixing a path with `@`, as in `@src/utils/auth.js`, delivers the file's content to the conversation and skips the wait for Claude to read it.